The new operations lead at a brewery inherits an MCP tunnel in claude.ai that feeds batch records to a production assistant. She wants to renew its credential, but the tunnel's page does not look the way her colleague described.

The difference may mean that the tunnel dates from the research preview. Three signs identify such a tunnel, and any one of them is enough:

- The page shows a **Beta** badge.
- The page shows **Beta token**.
- The page has no **Connect tokens** section.

When one of these appears, she should read the guidance titled Upgrading from research preview before she tries to replace the connect token, the credential that the tunnel client reads at startup. One exception applies: if the token has leaked, she responds to the leaked credential instead, even though the tunnel is a research preview one.